Samuel does QA for a small team about to ship a feature that lets customers link Zoom to a scheduling app. He has one afternoon and wants to know what to verify.

The partner-built Zoom plugin for Claude, in Anthropic's knowledge-work-plugins repository, supplies a testing checklist in its guide "Building a SaaS App with Zoom OAuth Integration". It has six items. Samuel should confirm that the user authorization flow works and that tokens are stored encrypted in the database. He should check that tokens auto-refresh before expiration and that meetings are created successfully via the API. The last two items match the guide's edge cases: the deauthorization webhook, sent when a user revokes access, is handled, and refresh token expiration is handled. In the guide's code, those two cases correspond to the `app_deauthorized` event and error code 4735.